`save_memory(category, note)` is the tool that lets the agent in the Agent SDK workshop's Python demo persist a memory. It is a standard Claude Agent SDK tool, written with the same `@tool` decorator pattern as the demo's research tools. The demo registers a memory server under the key `"memory"` and then allows its two tools:

```python
mcp_servers["memory"] = make_memory_server()
allowed_tools.extend(["mcp__memory__save_memory", "mcp__memory__list_memories"])
```

In the console, a write appears as a call to `mcp__memory__save_memory` with a category such as `'preferences'`.